**Q: I'd like to build a Claude widget and pass it around to my team. What limitations should I know about before I try?**

Sharing is the first one: as of the December 14, 2026 announcement, Claude's Home Screen widgets could not yet be shared. Anthropic gave two other warnings at that time. Because widgets were in beta, Claude may not get one right on the first try, though you can ask it to change what it made. Also, most health and finance connectors were not supported, which matters if you planned to base a widget on a connected app of that kind. All three limits describe the beta as announced on that date.